Step-by-step help articles stay distinct from one another in a prompt to Claude when each has its own number, heading and body. Anthropic's IT support example marks them up in XML to ground Claude's answers in that fixed information. The VPN article looks like this:

```text
<entry>
  <id>2</id>
  <title>Connect to VPN</title>
  <content>1. Install GlobalProtect from software center
2. Open GlobalProtect, enter "vpn.ourcompany.com"
3. Use AD credentials to log in</content>
</entry>
```

The numbered steps go inside `<content>`. Every further article gets its own `<entry>`, and the whole collection is enclosed in a single `<kb>` tag.